One matter's files stay off limits during work on another unless `Cross-matter context` is `on`. Outputs for the active matter go to `~/.claude/plugins/config/claude-for-legal/ip-legal/matters/<matter-slug>/`, and its `matter.md` supplies matter-specific context and overrides. When workspaces are enabled but nothing is active, the user is asked to choose with `/ip-legal:matter-workspace switch <slug>` or to answer `practice-level`. In-house users have the feature off by default and work from practice-level context. These rules govern matter handling in `oss-review`, the open source license skill in Anthropic's claude-for-legal `ip-legal` plugin.